`slack_channels.list` can return no channels for a given pair of Slack IDs. In the Claude Tag API, the beta for Claude Enterprise organizations that manages Claude in Slack, the fix is to set up the channel, which gives it an `slch_` ID. In a Slack Enterprise Grid, look for the channel under the Grid's ID first. This is the Python lookup in question:

```python
client = anthropic.Anthropic()

page = client.beta.organization.claude_tag.slack_channels.list(
    slack_workspace_id="T01ABCD2EFG",
    slack_channel_id="C05HJKL6MNP",
)
```